**My Claude Code Telegram bot has an easy-to-guess name. If I set the DM policy to `disabled`, strangers get blocked but my approved users still get through, correct?**

No, `disabled` drops everything, including allowlisted users and groups. The setting you want is `allowlist`. In the Telegram plugin for Claude Code, `dmPolicy` controls DMs from senders who are not on the allowlist, and it has three values:

- `pairing`, the default, replies with a pairing code and drops the message.
- `allowlist` drops the message silently with no reply, which is useful when the bot's username is guessable and pairing replies would attract spam.
- `disabled` drops all traffic.

Switch with:

```
/telegram:access policy allowlist
```